# Where data and tokens travel with the remote GitHub connector in Claude Desktop on third-party inference

GitHub publishes an open-source MCP server, github-mcp-server, and hosts a copy on its own infrastructure. When Claude Desktop is deployed on third-party inference, it can connect to that copy so that Claude works with an organization's repositories, issues, pull requests and more. The configuration is an ordinary remote entry in `managedMcpServers`:

```json
{
  "name": "GitHub",
  "url": "https://api.githubcopilot.com/mcp/",
  "transport": "http",
  "headersHelper": "/opt/org/bin/github-token"
}
```

The credential is a GitHub personal access token, and it starts on the device. The executable named in `headersHelper` writes `{"Authorization": "Bearer GITHUB_PAT"}` to stdout, substituting the actual token. A well-built helper retrieves a fine-grained token for the individual user from the organization's secrets manager, because a shared token makes all sessions act as one identity. The entry's `headers` object is meant for non-secret values and must not hold the token. From the device, the token moves only in request headers to GitHub's endpoint.

Neither the token nor the GitHub data passes through Anthropic's infrastructure. The same is true of the local connector, which runs a bundled copy of the server on the device. The data does have a second destination: anything Claude reads from GitHub becomes part of the conversation, and the conversation is sent to the organization's inference provider.

GitHub's github-mcp-server documentation is the authority on the hosted server. Admins should confirm there the endpoint URL, the authentication methods it supports and the token scopes that the needed tools require.